**`AnthropicForbiddenException` and related SDK class names**

`AnthropicForbiddenException` is the Anthropic C# SDK class for an HTTP `403`, a status that linked billing refusals (Claude Platform OAuth, beta) use along with `402`. The names across SDKs:

| SDK | `402` | `403` |
| --- | --- | --- |
| Base name | `PaymentRequiredError` | `PermissionDeniedError` |
| Ruby | `Anthropic::Errors::PaymentRequiredError` | `Anthropic::Errors::PermissionDeniedError` |
| Java, PHP | `PaymentRequiredException` | `PermissionDeniedException` |
| C# | `AnthropicPaymentRequiredException` | `AnthropicForbiddenException` |

Go has no per-status class and uses `*anthropic.Error` for both.